**Q: I'm reviewing integrations before we approve one. Am I right that the D&B Finance Analytics listing for Claude exposes five tools?**

Yes, the Claude marketplace listing for D&B Finance Analytics names exactly five tools:

- `fa_search_tool`
- `get_company_ownership_tree`
- `get_company_report`
- `list_folders`
- `manage_folder`

The listing gives these names without individual descriptions. Its example uses include asking about credit limits, business risk, portfolio health and ownership structure, as well as creating a folder and moving a company into it. For your approval review, keep in mind that the listing states a D&B Finance Analytics license is required.